A team runs a coding assistant on hosted Claude Managed Agents, where it reads up-to-date library documentation before proposing an upgrade. They are moving it to a self-hosted Claude Managed Agents server and want it to go on reading those pages. A second planned agent will research competing products.

Both agents are good fits for web tools: `web_search` for searching the web and `web_fetch` for reading pages. On a self-hosted server, these tools suit agents that research a topic or read current documentation, and agents moved from the hosted service that should keep their web access. Because a self-hosted server has both tools off by default, the migration needs an explicit step. The team checks that its inference provider supports the tools, sets `web_tools.enabled` to `true` in the settings file, and applies the change.